# How to Manage Spend Limits with the Claude API

The Claude API's beta Organization endpoints let an organization set spend limits, inspect them and respond to requests for an increase. The steps below follow a typical order.

1. **Set a limit.** Send a `POST` to `/v1/organizations/spend_limits`.
2. **Review the limits in place.** A `GET` on the same path lists the organization's spend limits. To read a single one, add its ID: `GET /v1/organizations/spend_limits/{spend_limit_id}`.
3. **Check where each member stands.** List Effective Spend Limits, at `GET /v1/organizations/spend_limits/effective`, shows every member's effective spend limit together with that member's period-to-date spend.
4. **Look for increase requests.** `GET /v1/organizations/spend_limit_increase_requests` returns them with the most recent first. Adding `/{spend_limit_increase_request_id}` to the path retrieves one request.
5. **Decide on a pending request.** Approval and denial are separate `POST` calls, and both apply to requests that are pending:

```
POST /v1/organizations/spend_limit_increase_requests/{spend_limit_increase_request_id}/approve
POST /v1/organizations/spend_limit_increase_requests/{spend_limit_increase_request_id}/deny
```

6. **Remove a limit.** Send `DELETE /v1/organizations/spend_limits/{spend_limit_id}`.

Two ID parameters are involved, and they belong to different paths. The `spend_limit_id` identifies a limit under `spend_limits`, and the `spend_limit_increase_request_id` identifies a request under `spend_limit_increase_requests`. The two list calls under `spend_limits` also differ: the plain path lists the organization's limits, and the `effective` path reports member by member. An administrator who is weighing a request in step 5 can use the step 3 call to see how much a member has spent so far in the period.